**If a request names a `redirect_uri` we never registered, does Claude's auth server still bounce errors to it? Also, any limits on what we register?**

It doesn't. In Claude Platform OAuth, a Beta Service that might not be suitable for production use, `auth.claude.com` sends errors to a `redirect_uri` only when that value matches a URI registered on your app. Given any other value, it doesn't redirect the browser at all, so no error parameters reach that address.

As for limits, each app can hold up to 10 registered redirect URIs, and none may include a fragment (the part that starts with `#`). `https://app.example.com/callback` is an acceptable form, while `https://app.example.com/callback#done` isn't.